An analyst at a logistics company builds an internal assistant on the Messages API. One of her remote tools draws a chart of weekly shipments, and she wants Claude to look at the chart itself when answering questions about it.

A beta change announced in Anthropic's Claude changelog on December 18, 2026 covers this case. It concerns the MCP connector, which lets developers connect to remote Model Context Protocol (MCP) servers directly from the Messages API. When a tool on such a server returns an image in its result, the connector now passes the actual image to Claude, so her shipment chart reaches Claude as a picture. She enables the beta by sending `mcp-client-2026-11-21` as her only MCP beta header.